A test-suite owner at a logistics company, Aaliyah, needs to sort years of accumulated tests before a language migration. She wants to know which ones survive and how to avoid forgetting what the others protected.

The categorize step of the Claude Code Migration Kit's 00b judge-setup prompt covers this. Claude takes the test census from the feasibility report's call #3, confirms it against the codebase, and puts every existing test in one of two classes. A portable test can be expressed as an external call that both implementations answer. An internal-bound test depends on functions, private state or language features that won't exist in the target language.

Internal-bound tests stay behind and do not enter the judge, the harness that compares old and new code. Claude notes the behavior they guarded so it isn't lost. Aaliyah receives the two counts as a grep/file receipt rather than a narrated total.